**I've got `roles/claude.user` and can send messages fine. Shouldn't that also get me into the Claude Console?**

It won't. With Claude Models on Google Cloud (Anthropic managed), opening the Claude Console takes an IAM role that permits it. Among the three predefined roles, `roles/claude.admin` on the project is the only one that does; `roles/claude.user` and `roles/claude.viewer` don't.

When you click **Open Claude Console** on the Claude page in the Google Cloud console, Google Cloud checks your IAM access and then redirects your browser to `platform.claude.com`, signed in to the project's Anthropic organization.

A Google page reading "Access blocked" has a different fix. Ask your Google Workspace or Cloud Identity administrator to allow the Claude Console.